`planned_qty` and `actual_qty` are fields of the pulse day record, the daily per-site row in Anthropic's claude-for-manufacturing plugin. Each maps a unit to a number, or is null when its export is missing. When either field carries two units, the contract has the reader plot two series, or one per unit, and never sum them. The sample day below carries both `each` and `box12`, so 1530 and 520 stay separate:

```yaml
planned_qty: { each: 1530, box12: 520 }
actual_qty: { each: 1502, box12: 509 }
```